**Design note: rotating MCP tunnel credentials while traffic continues**

An MCP tunnel on Claude Platform (research preview) connects Claude to MCP servers in a private network, and it depends on two credentials that rotate differently. Both rotations can be done from the tunnel's detail page in the Claude Console.

*The tunnel token.* The tunnel stack inside your network dials in with this token. **Rotate token** invalidates the existing token and issues a new one, but cloudflared connections that are already established are not cut. The plan is to rotate, redeploy the stack with the new value, and let the old connections drain.

*The CA certificate.* Anthropic verifies inner TLS to your proxy against the CA certificates registered on the tunnel. A tunnel has room for two active certificates, and the second slot is what makes a rotation without downtime possible. Follow this order:

1. Register the new certificate while the old one is still active.
2. Redeploy the proxy with the new key pair.
3. Confirm that traffic is flowing.
4. Click **Revoke** on the old certificate's row.

Revoking comes last because a tunnel left with no active certificate cannot accept connections. The old certificate does not vanish afterward. It stays in the list with a **Revoked** badge.

In step 1, upload only the certificate. The **Add certificate** window turns away private keys and any content that is not a BEGIN CERTIFICATE block. It takes pasted PEM text or a `.pem`, `.crt` or `.cer` file no larger than 8 kB. A new fingerprint and expiry in the list, along with the incremented slot count, show that the registration succeeded.